**Briefing: what the Quality Register dashboard shows**

*Subject: the Quality Register in claude-for-manufacturing, a plugin in Anthropic's claude-plugins-official GitHub repository*

**Purpose.** A run of the plugin's quality skills sees one NCR (nonconformance report) at a time, which is not enough to list open corrective actions. To close that gap, every NCR run and every 8D investigation run deposits a row in the register's own database. The row's shape is set by the quality register record contract.

**Refresh.** Whenever a run writes a row, the dashboard is rebuilt from all rows. The record supports chain 2 (inspection to CAPA, meaning corrective and preventive action) and chain 5 (supplier escape to alternate source).

**Statuses.** Each row is in one of four states:

- `blocked`: no requirement could be located, so `requirement_cited`, the one-line document and locator, is null.
- `awaiting_approval`: the NCR is not yet `approved`.
- `open`.
- `closed`.

**Contents and audience.** Readers will find an NCR reference and a one-line summary on each row, not the underlying documents. The NCR, the 8D and any material from a redacted customer pack are never stored there. Because rows include customer names and notification deadlines, the register is internal.

**Supplier questions.** The `supplier_caused` field, written by the `root-cause-capa` skill, stays null until the NCR is investigated and is true only when the supplier-caused flag was raised. The supplier signal itself is kept on the Supply Chain page rather than in the register.